Dana inherited a Model Context Protocol (MCP) server for warehouse stock questions. It asks the client's model for help with a long prompt saying "reply with ACTION: followed by a name", then picks the reply apart with regular expressions that often break.

That workaround reflects a gap in MCP sampling, the feature through which a server requests a completion from the client. When the proposal SEP-1577 was created on 2025-09-30, sampling did not support tool calling. Servers either emulated tool calls with complex prompting and custom output parsing, or were limited to simpler, non-agentic requests.

SEP-1577 answered this by adding `tools` and `toolChoice` to `sampling/createMessage`. Dana can define her stock lookups as tools with JSON schemas and drop the parser, provided the client declares `clientCapabilities.sampling.tools`. The current MCP specification holds the authoritative requirements.